Showing everyone's video in a Zoom session from React takes a short component: join, wait out the loading and error states with a message for each, then draw one player per participant, keyed by `userId`. The players render only while `isInSession` is true. This is the quick-start pattern of `@zoom/videosdk-react`, built on `useSession(topic, token, userName)` and `useSessionUsers()`.

```tsx
const { isInSession, isLoading, isError } = useSession(topic, token, userName);
const participants = useSessionUsers();

if (isLoading) return <div>Joining session...</div>;
if (isError) return <div>Error joining session</div>;

return (
  <div>
    {isInSession && (
      <VideoPlayerContainerComponent>
        {participants.map(participant => (
          <VideoPlayerComponent key={participant.userId} user={participant} />
        ))}
      </VideoPlayerContainerComponent>
    )}
  </div>
);
```